The Studytote plugin for Claude has two kinds of parts. The first is the Studytote MCP server, which the plugin connects and which in turn connects to studytote.com. The second is a set of five study-coaching skills that the plugin adds: assignment-coach, exam-prep, flashcard-review, study-coach and whats-due. Both parts are named in the plugin's listing in the Claude plugin marketplace.